The Enterprise Frontier Safeguards (EFS) beta is made available under the agreement that an organization has with Anthropic. EFS is Zero Data Retention for eligible organizations that use Claude's most capable models. Examples of the governing agreement include the Commercial Terms of Service (https://www.anthropic.com/legal/commercial-terms), the Service Specific Terms (https://www.anthropic.com/legal/service-specific-terms) and the Internal use only terms.